One tool, `osascript`, makes up the entire tool list of a Claude marketplace plugin built for macOS automation. That tool is the means by which AppleScript commands get executed on a Mac when Claude is asked to do something there. The plugin that ships this lone `osascript` tool is Control your Mac.